A university's IT coordinator, Tomasz, keeps a spreadsheet of forty library staff who should get Claude Cowork, and he expects to enable them one by one while keeping the admissions group out for now.

Claude Enterprise handles this through roles. Claude Cowork is a surface, meaning a place where members use Claude. Once a surface is on organization-wide, it is granted by attaching it to the role applied to a group, and every Custom-role member of that group gets it. A group whose role lacks the surface doesn't gain access.

Tomasz confirms that Claude Cowork is on for the organization, attaches it to the library group's role, and leaves it off the admissions group's role. He keeps one exception in mind: members on the built-in roles get every surface that is on, so the grant only sorts Custom-role members.